**Clickable phase cards in Claude flowcharts**

Phase cards are an element that Claude can include in an interactive process flowchart. Each phase of the process becomes a card, and clicking the card reveals the detailed documentation behind that phase. In the Claude Academy onboarding example, a card shows:

- the full process overview and qualification criteria
- key activities and deliverables
- common issues and success factors
- timeline and resource requirements